"What did I write down about the plumber?" asks a landlord who manages four flats. She remembers creating a to-do weeks ago and attaching some details, but she cannot recall which list it went into or what day it was meant for.

If she has Taskaid connected to Claude, the lookup is straightforward. Taskaid is a personal workspace for task management and day planning, available as a connector in the Claude marketplace. Claude can search her tasks in four ways: by state, by list, by text or by day. A text search for "plumber" fits her question, while a search by day would show what she scheduled for a given date. Once the right task turns up, Claude can read it in full, including its note, where her details are kept.